Months ago, a sound-design studio added audio tools to the container that its sample-cleanup agent works in, pushed it once and never touched it again. The developer would like to carry that same container unchanged into the next release on Kubernetes.

Reusing it is risky. In self-hosted Claude Managed Agents, a custom sandbox image that is outdated can leave sessions lacking features or unable to start. Running your own sandbox image on Kubernetes therefore adds work to every upgrade:

1. Open `kubernetes/sandbox/Dockerfile` in the new release's archive and compare the studio's Dockerfile with it.
2. Rebuild the custom sandbox image.
3. Push the rebuilt image.

The comparison shows what the new release's sandbox contains that the studio's version doesn't yet reflect. As with most special-case upgrade work, the developer does this while the old release is still running.